The `max_tokens` cap on the Message Batches API was raised to 300k on March 30, 2026. The change had conditions: it covered Claude Opus 4.6 and Claude Sonnet 4.6, and requests had to include the beta header `output-300k-2026-03-24`. Anthropic presented it as a way to generate longer single-turn outputs, naming long-form content, structured data and large code generation tasks as uses.